The default for `clear_thinking`, which applies when thinking is on and no explicit configuration is given, differs by Claude model and matters for the beta advisor tool. Opus models before Claude Opus 4.5, Sonnet models before Claude Sonnet 4.6 and Haiku models through Claude Haiku 4.5 use `keep: {type: "thinking_turns", value: 1}`, which causes advisor-side cache misses. All turns are kept by default on Claude Opus 4.5 and later Opus models, Claude Sonnet 4.6 and later Sonnet models, Claude Haiku 5.5, and Claude Fable and Claude Mythos models.